A museum kiosk answers quick questions about opening hours and exhibits. Its system prompt has long included "answer directly without deliberating," which Claude Fable 5.1 usually obeyed. Since the move to Claude Fable 5.2 at the default `high` effort, replies to easy questions start slowly.

The sentence has stopped doing its job. At `medium` effort and above, adding such a line doesn't keep Claude Fable 5.2 from thinking. The control that fits is the effort level, which on Claude Fable 5.2 determines how much the model thinks, how many tool calls it makes, how long a turn lasts and how many tokens it consumes.

The developer makes two changes: delete the instruction to skip deliberation, and lower the effort level. Because the amount of thinking at each level can vary between models, the new level should come from a fresh test against the kiosk's own evals.